Everything at a ticketing startup is provisioned from a CI pipeline, and an engineer wants that pipeline to also grant a second automation full administrative reach over the company's Claude organization.

The Admin API does not allow that step. In Workload Identity Federation (WIF), a federation rule binds an identity provider to a service account (a non-human identity) and carries an `oauth_scope`. OAuth-authenticated callers can create or modify only rules whose `oauth_scope` is `workspace:developer` or `workspace:inference`. A rule with any other scope, such as `org:admin` or `workspace:manage_tunnels`, has to be created or modified in the Claude Console. The limit covers OAuth callers generally, so a token from a person's own login does not get around it. The engineer therefore sets up the `org:admin` rule in the Console and leaves the `workspace:developer` and `workspace:inference` rules to the pipeline.